**Q: Our client treats every resumption error from the Claude beta Messages API as a 400 and throws the token away. I take it `resumption_token_check_unavailable` works the same way?**

It does not. `resumption_token_check_unavailable` returns HTTP 529, whereas the four other listed resumption errors return HTTP 400: `resumption_request_changed`, `resumption_token_invalid`, `resumption_token_required` and `resumption_token_unusable`.

The 529 error means that the server cannot check `resumption.token` for a temporary reason. The token stays usable, so your client should keep it and send the same request again. Its `details` object is `BetaResumptionTokenCheckUnavailableErrorDetails`, with `error_code: "resumption_token_check_unavailable"`.